**Q: I'm new to Claude and about to import memory from another AI service. What kinds of things does the suggested export prompt actually pull out?**

The prompt Anthropic recommends asks your other AI service to cover six categories:

- Instructions you gave about how to respond: tone, format, style, "always do X", "never do Y"
- Personal details: name, location, job, family, interests
- Projects, goals and recurring topics
- Tools, languages and frameworks you use
- Preferences and corrections you made to its behavior
- Any other stored context not covered above

You then paste the output into Claude's memory import flow on the web or in Claude Desktop. Claude's memory focuses on work-related topics, so personal details unrelated to work may not be retained even though the prompt asks for them.